After an acquisition, a hospitality group runs two separate employee login systems. Its enterprise architect is asked to set up Claude for everyone and suggests starting with any structure and rearranging it afterward.

That plan is risky for a Claude Cowork deployment. Cowork lets employees delegate multi-step work to Claude, and the org architecture is chosen during planning, before touching any admin console. The decision shapes every later setup step and is challenging to change later. There are three options:

- A single org with role-based access controls (RBAC) and groups
- Parent-child
- Multiple parents

Two factors drive the choice: how many identity providers (the systems that manage employee logins) the enterprise has, and how much data isolation it needs. The architect has an answer to the first and should settle the second before committing to a structure.